**I want to log the token count of each Claude request just before it goes out. What's the shortest way in Rust?**

Convert the params you were about to send. In Anthropic's beta Rust SDK, `MessageCountTokensParams::from(&params)` turns an existing `MessageCreateParams` into the input for token counting, and `client.messages().count_tokens(...)` accepts that value.

```rust
let count = client
    .messages()
    .count_tokens(MessageCountTokensParams::from(&params))
    .await?;

let message = client.messages().create(&params).await?;
```

The conversion takes a reference, so `params` remains available for the real `create` call afterward. You describe the model and messages a single time, and both the counting call and the Messages request are built from that one description.